The grader gave case 14 a failing mark, and the transcript mentions only `forecast_plot.png`. The developer of this Claude-powered garden-watering planner cannot tell whether the plot had wrong axes, missing data or no fault at all.

The `/claude-api hillclimb` workflow asks that a human reviewing a case be able to see the actual artifacts the flow consumed or produced, not merely their filenames. That covers input images and PDFs, computer-use screenshots, generated HTML, SVG or plots, and files the model wrote. Inputs are listed in `attachments` on the `results.jsonl` row. Outputs are written under the variant directory and listed on the trace turn that produced them:

```json
{"role":"assistant","content":"...","attachments":[{"kind":"image","ref":"v1/out/case_14.png"}]}
```

With the full viewer, the plot renders in the Transcripts tab below that turn. Otherwise the reviewer opens it from the referenced path, which stays relative to the flow root.